**A good token and still a 403: check the sending address**

On Claude Platform, the machine that sends a request can matter as much as the token. Say your access token for flagged messages has the right scope and role, yet the Safety Cases API answers a flagged message read with 403. Look at the address that the request left from. If your organization has an IP allowlist, send the read from one of the addresses on that list.